**Handover note: the TypeScript report worker**

You are inheriting a worker that lets `claude-opus-5-6` start data exports through the Claude Messages API. Exports take minutes, so the worker uses async tools: it acknowledges each call at once with a running result and posts the finished result later. These are the lines that make that work:

```typescript
const client = new Anthropic({ maxRetries: 10 });

const tools: Anthropic.ToolUnion[] = [
  // the export tool goes here
  { type: "wait_20261101", name: "wait", max_wait_seconds: 600 },
];

const first: Anthropic.ToolResultBlockParam = {
  type: "tool_result",
  tool_use_id: toolUseId,
  content: "Started the export. It is still running.",
  status: "running",
};
```

The 10 retries keep a short API overload from ending the loop while an export is in progress. The wait tool is required, and our code, not the API, does the waiting and applies the 600-second limit.

No beta header is sent today, and that is correct, because async tools need none. A ticket in the backlog proposes server-side `fallbacks`. That feature is beta, so taking the ticket means calling `client.beta.messages.create` and sending the header for `fallbacks`.

The job is smaller than it sounds. TypeScript's beta types, like Python's, contain `status` and the wait tool, so the logic is untouched. Rename four types:

- the `tools` array element becomes `Anthropic.Beta.BetaToolUnion`
- `first` and the final results become `Anthropic.Beta.BetaToolResultBlockParam`
- conversation messages become `Anthropic.Beta.BetaMessageParam`
- response blocks become `Anthropic.Beta.BetaContentBlock`

Read the rule for fallback models with async tools before you ship that change.